`print(text, end="", flush=True)` is the line that puts streamed Claude API text on screen in Python. The `flush=True` argument shows tokens immediately, and output from a stream should always be flushed. The `end=""` argument keeps `print()` from adding a newline after each chunk. The same line works in the SDK's async form, where `async_client` is the async SDK client:

```python
async with async_client.messages.stream(
    model="claude-opus-5-6",
    max_tokens=64000,
    messages=[{"role": "user", "content": "Write a story"}]
) as stream:
    async for text in stream.text_stream:
        print(text, end="", flush=True)
```